An ecologist needs to pick one of ten field plots by chance, and a plain request to an AI for a random number tends to return 7, the likeliest human answer. The Claude Academy course AI Fluency for Scientists (beta) gives a different prompt to paste into a new chat at claude.ai:

```
Make a small random number generator and use it to pick a random number between 1 and 10.
```

Phrased this way, the request yields an actually random number. Claude stops predicting the likeliest reply. It writes a short program, runs that program, and reports the result. She can number her plots 1 to 10 and go to whichever plot the program returns.